**Decision guide: which channel delivers a Claude Code policy?**

An administrator on a Claude for Teams or Claude for Enterprise plan can deliver Claude Code policy through server-managed settings, fetched from Anthropic's servers, or through endpoint-managed settings, placed on devices by MDM (mobile device management), registry policies or managed settings files. The kind of setting decides the channel.

**An ordinary settings key.** Most keys work in any scope, including user and project settings files.

**A managed-only key.** A handful of keys, among them permission and plugin controls, are read only from managed settings. Putting one in a user or project settings file has no effect.

**A rule allowing or denying MCP (Model Context Protocol) servers.** Deliver the `allowedMcpServers` and `deniedMcpServers` policy keys in server-managed settings.

**Remote MCP servers for members.** On Claude Code v2.1.259 or later, server-managed settings can provide them with `managedMcpServers`. The key accepts `http` and `sse` servers only, and it doesn't take exclusive control.

**Exclusive control through a file.** That is the behavior of `managed-mcp.json`, which can't be distributed through server-managed settings. Deploy it at its system path. Claude Code reads it there separately from the managed settings tier, so it keeps applying while server-managed settings are in effect.

**A setting restricted to OS-level policy sources.** Server-managed settings don't honor keys such as `policyHelper` and `wslInheritsWindowsSettings`. Use MDM or a system `managed-settings.json` file. One condition remains for `policyHelper`: deployed that way, it runs only when its source is the one selected under the precedence rules within the managed tier.